At a restaurant chain, a manager steps away from an approval prompt for a menu price change. Ten minutes later she clicks "approve". By then other calls have piled up, and the price changes even though a colleague had interrupted the agent in between.

Both effects come from a client that handles tool calls one at a time in a single event loop on Claude Managed Agents (beta). While someone considers one `agent.custom_tool_use` call, the other calls wait. The pending call can also close during that wait, for example after an interrupt or when the server archives its thread, which happens no later than the end of the thread's workflow run (a background execution of a multi-agent program). Such a client still runs the tool.

The platform can refuse a late result, which the Python SDK raises as `anthropic.BadRequestError`, but the price change has already run. The chain's own approval code has to account for this.